While writing a handout for library staff about plugins for Claude, a reference librarian tried to sort one plugin's long tool list into groups. He had the search tools and the paper tools arranged, and he wanted to know how many entries belonged under the heading "agent."

For the Firecrawl plugin, which the Claude marketplace lists as a way to "Search and extract web data," the answer is three. Among its 13 tools, these carry the word in their names:

- `firecrawl_agent`
- `firecrawl_agent_status`
- `firecrawl_agent_activity`

They are easy to pick out because each begins with `firecrawl_agent`, and two of them add a suffix, `_status` or `_activity`. They appear as the last three entries in the tool list on Firecrawl's marketplace page. The librarian put the three names under his heading and placed the other ten elsewhere.